**The callback endpoint that never heard about the job**

A real-estate startup has an agent summarize inspection reports for a whole portfolio. The developer set up a webhook receiver and expected a call when the background job started and finished. No such call came.

The job is a workflow run in Claude Managed Agents (beta), where the server executes a program the agent wrote to run many agents. Run events such as `workflow_run.created` and `workflow_run.status_ended` don't trigger webhooks, which explains the silence.

There are two places to get them. They arrive on the session's event stream, which is the stream of the primary thread, so a connected client sees them as they happen. Listing the session's events returns them too, which suits a backend that checks periodically for `workflow_run.status_ended`.